**Comparing the ways a Canva design goes wrong in social-content-engine**

Anthropic's small-business plugin includes a skill called social-content-engine, whose gotchas file describes several failures of Canva autofill, the job that fills a template's fields with supplied values. An `asset_id` is the identifier that points an image field at an uploaded asset. The cases below are as that file reports them.

| Cause | What is rendered |
|---|---|
| A social template has more image slots than there are photos (Instagram carousels and product grids can have 3+) | Canva's stock landscape graphic, generic clouds and green hills, in each unfilled slot |
| A field value is missing, or the referenced `asset_id` doesn't exist | A professional-looking template with blank white rectangles in place of the product photo and headline |
| An image field receives an empty string, a file path, a URL, or a stale or invalid `asset_id` | The template's default placeholder graphic, so the hero image is stock art |

All three failures are silent. With unfilled slots, the design seems complete until the owner opens it, and with invalid values Canva raises no error. The first row concerns social templates only, since email rows in this skill skip Canva entirely.

The job status does not expose bad images either. `status: success` says that Canva accepted the request and produced a design, and nothing about whether the images are right. A job with an empty, stale or wrong-typed `asset_id` still reports success while the design shows default placeholder graphics.

A different failure is obvious at once: a partial carousel of previews in which one design appears as a gray "Show Image" rectangle. The file warns against presenting it, because the owner then loses trust in the remaining designs even though they are fine.